**Tracing a stale number to the run or the export**

When a figure on a plant dashboard looks old, the cause may be the run that published the page or the export that supplied the data. One timestamp cannot separate those cases, because publication time and data freshness are different. For that reason the Claude for Manufacturing plugin's style guide replaces the usual "Generated" line with a pair of times, "Updated" and "data as of", in the header of a live dashboard. The guide describes this as carrying two clocks:

```html
<p class="meta">Fairview Plant · Updated Sep 1, 2026 04:12 · data as of Sep 1, 2026 03:52</p>
```